One piece of startup code can serve both a development run and a `bun build --compile` executable of a TypeScript Agent SDK app, with no edits between the two. When compiled, the embedded Claude Code binary is copied from the executable's virtual filesystem to a per-user temp directory, and you get its real path back. When not compiled, the path you passed in comes back as it was. The function with this behavior is `extractFromBunfs()`:

```typescript
import { extractFromBunfs } from "@anthropic-ai/claude-agent-sdk/extract";
```